**Plugin Create**

Plugin Create is a plugin provided by Anthropic that helps users build custom Claude plugins from scratch. It walks the user through the process of making a plugin, which is a package bundling skills, connectors, and sub-agents. A user can also start from any Anthropic-built template and modify it.